Claude Opus 4.1 demonstrated top performance on the Finance Agent Benchmark, according to Anthropic's financial services guide to building autonomous AI agents. The guide reports that the model outperformed competitors on critical financial reasoning tasks. Those tasks ranged from analyzing earnings transcripts to building complex valuation models. The result appears under the guide's heading "Achieve superior financial reasoning and analysis".